Every trouble report from the agent gets rethrown as an exception in a spreadsheet-cleanup utility for accountants. The C# worker dies at that point and never learns how the job ended.

With Claude Managed Agents (beta), a `BetaManagedAgentsSessionErrorEvent` in the session's event stream is something to log, not a reason to leave the loop. Its type is available at `error.Error.Type.Raw()`. Should the session give up, an idle or terminated event follows, and only a client that keeps reading will see it:

```csharp
switch (e.Value)
{
    case BetaManagedAgentsSessionErrorEvent error:
        Console.Error.WriteLine($"Session error: {error.Error.Type.Raw()}");
        break; // leaves the switch; the loop continues
}
```

Here `e` is an item from `await foreach (var e in stream.Enumerate())`. The exit decision belongs to the cases for `BetaManagedAgentsSessionStatusTerminatedEvent` and `BetaManagedAgentsSessionStatusIdleEvent`, where an idle event ends the loop unless its `StopReason.Value` is `BetaManagedAgentsSessionRequiresAction`.